**Strict tool use: two common use cases**

In the Claude API, strict tool use means setting `strict: true` on a tool definition so that Claude's tool inputs follow the tool's JSON Schema. It has two common use cases. The first is validated input for one tool, where the parameters must match the schema exactly. The second is an agentic workflow, where a multistep agent relies on several tools and each has guaranteed parameters. In both cases the guarantee holds when the stop reason is `tool_use`.